An IAM role whose name begins with `anthropic-efs-` avoids a blanket denial on a customer-held Enterprise Frontier Safeguards (EFS) bucket in Amazon S3 only when three things hold. It belongs to the AWS account that owns the bucket, it has no path, and its name continues with this bucket's 20-character `role_digest` and a hyphen. Otherwise every S3 action is refused, so a role of your own, such as the one running Terraform, should avoid that prefix in its name and path. The enforcing bucket policy statements are `OnlyThisStacksAnthropicRoles` and `NoAnthropicRoleUnderAPath`.